**"Scorecard delivered" (Research Desk rubric, criterion 1)**

"Scorecard delivered" is the first criterion in the filing-analysis rubric of the Research Desk, Anthropic's sample Claude Managed Agents workshop in anthropics/cwc-workshops. It checks the output file of the agent that analyzes one ticker's SEC filing:

```
/mnt/session/outputs/scorecard.json
```

The file must exist, parse as a single JSON object, and contain every required field with the documented types. Numbers have to be numbers, `guidance_tone` and `confidence` have to come from the allowed values, and list fields have to stay within their caps. The analyst's final reply must also contain the same JSON.